The shop foreman for a school bus contractor spends his days on the vehicles themselves: which bus is which, what each device reports, and which faults are still open. His fleet is managed in MyGeotab, and he wants to see whether anything available in Claude deals with vehicles at that level.

He can check the tool list of MyGeotab MCP, a Claude marketplace plugin that brings live MyGeotab data into Claude. Its tools named for vehicles, devices and faults include `DecodeVins`, `DismissFaults`, `GetDevicesInformation` and `GetPostedRoadSpeedsForDevice`. Those named for compliance include `GetHosRuleSets`, `EmissionEnrollDevices` and `GetEmissionComplianceDeadline`. These names sit alongside the listing's own claims that users can stay on top of diagnostics, maintenance and compliance across the fleet and can acknowledge faults without leaving the conversation.